An opera house uses an agent to draft season programme notes with parallel helpers. The description of its delegation tool says only when delegation is allowed. The dramaturg finds unchecked dates, missing composers and work sliced into odd fragments, and the developer wonders what else the description should say.

Claude Platform's orchestration mode example, a session switch for default multiagent fan-out, puts more than consent rules into its Workflow tool description. Granularity guidance tells the model how to size the fan-out: one subtask per distinct concern, component or question. Three quality patterns are also named for the model to reach for:

- **A verification wave:** a second set of agents checks the first set's findings against the source material.
- **A completeness critic:** one agent hunts for what the others missed.
- **Multiphase sequencing:** separate workflow calls for successive phases, with results read in between.

Fan-out multiplies token usage, so the mode suits work worth that cost.